**Q: I'm new to this. Claude made up test inputs for my prompt template, but where do the "right" responses come from? Do I have to write every one by hand?**

Not necessarily. Those ideal responses are called golden answers, and the Claude Cookbook recipe "Generate synthetic test data for your prompt template" (August 2024) gives two ways to get them. You can write them yourself from scratch, or you can have Claude write an answer and then edit it to taste. In both routes you shape the final text, since the second one includes your editing pass. Once a synthetic test case has its golden answer, the pair can go into your prompt as one of several multishot examples, meaning sample inputs shown with their ideal outputs.